**How to lift the Always allow limit on Microsoft 365 connector tools**

This procedure is for admins on Claude Team and Enterprise plans who see a notice about the connector's 11 limited tools: the three that send email (`outlook_send_mail`, `outlook_forward_mail`, `outlook_send_draft`), the four that create, update, delete or respond to calendar events, `outlook_set_vacation`, and the three that send Teams chat or channel messages. While the limit holds, users approve every use.

1. **Weigh the effect first.** With Always allow, Claude may use a tool without asking anyone, including in "Automatically approve" mode and in some scheduled tasks, such as a cloud scheduled task set to "Automatically approve" or a Claude Code routine. With Always ask, scheduled tasks in the cloud may wait for approval or finish without the tool.
2. **Set the tool to Always allow** in Review write tools, in Review tool restrictions or on the Tools tab.
3. **Repeat on every Microsoft 365 connector** if the organization has more than one.
4. **Save old settings again.** An Always allow saved before November 9, 2026 leaves the limit in place until an admin re-saves it.
5. **Tell members.** The limit ends right away for each tool you set, and users can then choose Always allow. Anyone who chose it in the past may stop being asked at once; Claude asks the others by default until they choose it.

For tools you leave alone, users keep approving each use until the limit is removed on or after December 9, 2026. Tools still unset by then change to Always ask, unless the whole connector is set to Blocked.

Organizations that have enabled HIPAA aren't part of these changes. They get no notice, and neither setting Always allow nor first adding the connector ends their limit.